**My `zoom` and `screenshot` implementations return whatever the display gives me. A colleague says the SDK normalizes image size on the way out. True?**

Your colleague is mistaken. The beta computer toolset in the Claude Python and TypeScript SDKs leaves image dimensions alone and does no resizing. When your driver's `screenshot` or `zoom` tool returns a `BetaScreenshotResult`, Claude reads it as one image block, at the size you produced.

If that image exceeds the limits of the model you're calling, the Claude API rejects it. Sizing is therefore a job for your driver, the code you supply to operate the desktop: bring each image within the model's limits before you return it.